When a deny or ask rule refused a Claude Code tool call or required a prompt, telemetry from v2.1.307 through v2.1.311 can tell you whether that rule came from managed settings. Look at the `category` attribute of the OpenTelemetry event `claude_code.safety_event`. A rule from managed settings produces `"managed_policy"`, and a rule from anywhere else produces `"permission_rule"`. In either case the `rule_source` attribute supplies the detail, with values such as `"policySettings"`, `"userSettings"` or `"projectSettings"`. From v2.1.312 on, the safety event is no longer sent, so use the `tool_decision` event for refused tool calls.